Large inputs drive up Claude API cost in different ways, and each kind has its own remedy. When users can submit input of any length, measure it before accepting it, using token counting as the gate. Oversized images should be scaled down to the resolution the task requires. Tables and PDFs holding something to extract or compute go to the Files API paired with code execution; without such work, the sandbox merely adds tokens.